**How a missing key shortens retention for protected users**

A shorter retention period can reach users whose Claude Desktop on third-party (3P) sessions were meant to be kept, if their policy omits one of the three keys and a later policy, the catch-all for instance, supplies it. The fix is a complete policy that matches those users alone and comes ahead of any other that matches them. Its `desktop` block gives `3650` to `chatSessionRetentionDays`, to `codeSessionRetentionDays`, and to `coworkSessionRetentionDays`, the older name for `taskSessionRetentionDays` that is used in this setup. This is how sessions are kept through a Claude apps gateway.